**Q: Hi! I prefer TypeScript. Can the main file of my Claude Code mod be TypeScript, and how does it get the settings my users configure?**

Yes. The main file, called the hooks module, can end in `.js`, `.mjs`, `.cjs`, `.jsx`, `.ts`, `.mts`, `.cts`, or `.tsx`. It has to be an ES module, and it exports `register(on, options)`:

```js
export function register(on, options) {
  // register hooks with on
}
```

User settings arrive in the second argument. `options` holds the values of the `userConfig` fields that your plugin manifest, `.claude-plugin/plugin.json`, declares. Defaults are already filled in, so a field with a default has a value in `options` even when the user never set it.